The Browser Automation Demo in Anthropic's claude-quickstarts repository runs in a Docker container and gives visual access to its browser through a VNC/NoVNC server. For the case where the browser is not visible, the README suggests three steps: check that port 6080 is accessible, try refreshing the NoVNC page, and ensure that Docker has sufficient resources allocated.